Before replaying captured conversations to test preserved thinking on the Claude API, find out how many `thinking` blocks the assistant turns contain. The check compares those blocks with the conversation that produced them, and a capture without any gives a meaningless perfect result. You can get the number to be replayed without sending a request by running the probe script `drop_block_probe.py` on the capture directory with `--dry-run`:

```text
python3 drop_block_probe.py captures/ --dry-run
```